A team with a code review bot on `claude-opus-5-5` guesses at lost reasoning by eyeballing answer quality. They would like a machine-readable signal that points to the exact spot in the history they sent.

The Claude API provides one under the beta header `thinking-binding-controls-2026-08-01`. A response from a model that supports thinking then has an `input_transformations` array next to `usage`. An empty array means that nothing was dropped and nothing invalid was let through. Otherwise each entry carries `type`, `path`, and `reason`:

```json
{
  "input_transformations": [
    {
      "type": "thinking_dropped",
      "path": "messages.1.content.0",
      "reason": "prefix_binding_mismatch"
    }
  ]
}
```

The `path` always matches the block's place in the request as sent. The position in the 400 error "The block is bound to a different conversation" is less direct: it can be lower than the array index when the history holds `role: "system"` messages or consecutive messages of one role.